"Is this cap for today, this week or the whole month?" asks the manager of a customer support team, looking at a $500 ceiling on Claude usage. The answer is in the `period` field of the `SpendLimit` object, the configured spending cap in the Claude platform's organization API. The field has the type `SpendLimitPeriod` and gives the length of the window over which the limit resets. It takes one of three values: `"daily"`, `"weekly"` or `"monthly"`.

The `amount` field caps spend within each period, so the two fields have to be read together:

```json
{
  "amount": "50000",
  "currency": "USD",
  "period": "weekly"
}
```

Here the amount is in cents, so the cap is $500.00 within each weekly window. The same amount with `"daily"` would cap spend at $500.00 within each daily window.